Planning to pass this beta on to your customers? On Claude Platform on AWS, that requires Anthropic to approve your company for it. An organization that lacks such approval may use the feature internally and nowhere else. The rule is one of the limits attached to getting Enterprise Frontier Safeguards (EFS), so settle whether your traffic is internal or customer traffic while planning your setup.